**How can I see what a user can actually do?**

*One of our people is in four groups with different custom roles on Claude Enterprise, and I've honestly lost track. Is there a combined view?*

Use "View effective role." It shows the combined result across custom roles: every capability, admin permission, and connector, along with the role that grants each one.

Go to Organization settings > Members, find the person, open the "⋮" menu on the right side of their row, and select "View effective role." Groups have the same option in Organization settings > Groups.

For members, the option appears only when their role is set to "Custom" and they have at least one custom role assigned through a group.